**Converting a YAML config to JSON and collecting the result with Claude Managed Agents (Python)**

Goal: hand an agent `settings.yaml`, have it produce a corrected JSON version, and download that version. Both formats are supported in Claude Managed Agents (beta), along with the other data formats `.csv` and `.xml` and documents such as `.txt` and `.md`. The steps use the Files API; on Amazon Bedrock, sessions get files without it. The code assumes that `client`, `agent` and `environment` already exist.

Step 1. Upload the file and mount it in the session's sandbox.

```python
from pathlib import Path

file = client.files.upload(file=Path("settings.yaml"))
session = client.beta.sessions.create(
    agent=agent.id,
    environment_id=environment.id,
    resources=[
        {"type": "file", "file_id": file.id, "mount_path": "/settings.yaml"},
    ],
)
```

Step 2. Word the task around a new file. The mounted `settings.yaml` is a read-only copy, and the agent has no way to alter the original upload. Any corrected version has to be written to a new path in the sandbox, so ask for `/mnt/session/outputs/settings.json`. That directory is the right target because files written there become available through the Files API, scoped to this session.

Step 3. List the session's files and download the result. Filtering by `scope_id` requires the `managed-agents-2026-04-01` beta header, passed explicitly.

```python
files = client.beta.files.list(
    scope_id=session.id,
    betas=["managed-agents-2026-04-01"],
)
for f in files:
    if f.filename == "settings.json":
        client.files.download(f.id).write_to_file("settings.json")
```

An output can show up a few seconds after the session goes idle. If it is missing, list again after a short delay.